**What can I actually do with the Ivo plugin from the Claude marketplace? I'm new to all this.**

The Ivo plugin, which is listed in the Claude marketplace, connects Claude to Ivo so that you can work with your contracts from a conversation. Once connected, you can explore the contracts, ask questions about them, compare their terms, and retrieve data that has been extracted from them. Retrieved data comes with supporting quotes, so the answer is accompanied by evidence you can check. To use it, you need a paid Ivo account with Intelligence access and permission to the contract rooms you want to work with.